An error handler in a tailor's measurement-intake app prints "check your key" whenever Claude in Microsoft Foundry refuses a request. This week the message keeps appearing, yet the key is right. The raw response shows `403 Forbidden`.

The handler merges two errors that call for different checks:

* **`401 Unauthorized` or `Invalid API key`** concerns the credential. Verify that the API key is correct, or, when authenticating with Microsoft Entra ID, that the access token is valid and has not expired.
* **`403 Forbidden`** concerns permissions. The Azure account might lack what it needs, so make sure an appropriate Azure role-based access control (RBAC) role is assigned, for example **Foundry User** or **Cognitive Services User**.

For this app, the next step is to check the account's role assignment, and then to split the handler into one message per status code.